# How to build the Allowed workspace folders list in Claude for Government

**Allowed workspace folders** is a Claude for Government setting on the admin portal's **Config** page, under Sessions and access. It decides which folders members can pick as a project folder in Claude Desktop, and its default is **Any folder**.

1. **Decide whether to allow any folder at all.** Checking **Block all workspace folders** allows none. Chat and Cowork are still usable in that state, because Claude can work in folders that it creates inside its own sandbox.
2. **List parent folders.** Every subfolder of a listed folder is included, so one entry covers the tree beneath it.
3. **Cover both operating systems.** If every entry is a Windows path, Mac users have no allowed folder. Add a Mac path, or start an entry with `~`, which stands for each member's home folder on Windows and Mac alike.
4. **Handle OneDrive explicitly.** On Windows, `~/Documents` means the local Documents folder in the user profile. It does not mean a Documents folder redirected to OneDrive, which needs a variable such as `%OneDriveCommercial%` or `%OneDrive%`.
5. **Consider an unsynced folder.** Code sessions and similar work create many files, and a local folder that is not synced suits them.

These two entries use home-relative paths and work for both Windows and Mac members:

```
~/Documents
~/ClaudeWork
```

The list has one limit to keep in mind. It governs which project folders can be picked, but shell commands that Claude runs in a Code session can still read files elsewhere on the device as far as this setting is concerned.